# Decision guide: cloud environment or self-hosted sandbox for Claude Managed Agents

Claude Managed Agents (beta) can run an agent's tools in a cloud environment or in a sandbox that you host. Cloud is the recommended choice unless the tools must run on infrastructure you control. The questions below show what the decision does and does not affect.

**Can your team isolate and harden a sandbox?** Self-hosting makes both tasks your responsibility. Choose cloud and Anthropic secures the sandbox.

**Does the agent depend on environment variable credentials?** These vault credentials are unavailable to self-hosted sandboxes, so such an agent needs a cloud environment.

**Do you expect your firewall to govern everything the agent touches?** It will not. The firewall is where a self-hosted deployment sets the traffic limits that `limited` networking supplies for cloud environments, but two paths lie outside it:

- MCP servers declared by the agent are not constrained by the firewall. Review them, along with the ones your application configures for a session.
- Web search and web fetch run on Anthropic's servers. Use the domain list on each tool, `allowed_domains`, to narrow what it can reach.

**Are you hoping for different compliance coverage or session history retention?** The location of the sandbox alters neither. Managed Agents has the same coverage and keeps session history for the same period under both options, so these are not grounds for choosing one.